Anthropic said in "Seven security projects for defenders to start now," dated December 18, 2026, that it remained optimistic that AI will favor defense in the long run. The article, written by Cybersecurity Lead Michael Moore, added that how much agents can help depends on the data they can reach and how safely an organization can ship changes. Its seven projects aim to improve both.